**Alert specification: write failures on an EFS bucket**

*Scope:* customer-owned buckets used by Enterprise Frontier Safeguards (EFS), which is in beta.

**Alert A: the bucket for Sealed Safety Data can't be written.** Sealed Safety Data is the encrypted copy of prompts, responses, and model reasoning. Treat this alert as urgent even while traffic looks healthy, because requests to the workspace keep working during a grace period of up to 24 hours. Once that period ends, Anthropic might refuse them.

The first action is to tell the Anthropic account team as soon as the failure is noticed. Anthropic retries failed writes for a limited time, never diverts this data to Anthropic-managed storage, and deletes what hasn't reached the bucket. The alert text should show the clock that applies, counted from the time of the request:

| Bucket and platform | Clock |
| --- | --- |
| Amazon S3, Claude Platform | Undelivered data is deleted at about 72 hours |
| Amazon S3, any other platform | Deletion can come as early as about a day |
| Google Cloud Storage | Restore within about 46 hours; retries stop by about 72 hours, then the data is deleted |

For Google Cloud Storage, add two lines. Each workspace must stay on the bucket, or the data can be lost. Nobody can recover the data after deletion.

**Alert B: only the storage for Transcripts and Safety Correspondence can't be written.** Transcripts are readable prompts and responses, and Safety Correspondence means Safety Cases, Safety Notices, and Safety Case Responses. On Claude Platform and Claude Platform on AWS, a failure of this storage alone doesn't block requests. The team receives no Transcripts or Safety Cases there until Anthropic can write again.